Keeping a hand-written list of inputs in step with a separate TypeScript interface had become a chore for Amara, who writes agent tools for a library catalogue. One of her projects uses Zod 3 and another uses Zod 4.

The TypeScript Agent SDK's `tool()` function lets her declare inputs once. Its `inputSchema` argument is a Zod schema shape (`AnyZodRawShape`) that defines the input parameters, and both Zod 3 and Zod 4 are supported. Its `handler` argument is an async function `(args, extra) => Promise<CallToolResult>` that executes the tool logic. `args` is typed as `InferShape<Schema>`, so its type comes from the schema:

```typescript
import { tool } from "@anthropic-ai/claude-agent-sdk";
import { z } from "zod";

const findBook = tool(
  "find_book",
  "Find a book by title",
  { title: z.string() },
  async ({ title }) => {
    return { content: [{ type: "text", text: `Matches for: ${title}` }] };
  }
);
```